# Design note: two table shapes for chat and Cowork analytics

A warehouse that loads rows from the Claude API's List User Activity endpoint (`GET /v1/organizations/analytics/users`, beta organization analytics, Claude Enterprise plan, `read:analytics` scope) meets four objects for chat and Cowork activity, but only two field sets.

**The chat shape** comes from `chat_metrics`, which holds claude.ai activity in twelve counters:

- Messages and conversations: `message_count`, `thinking_message_count`, `distinct_conversation_count`, `shared_conversations_viewed_count`
- Connectors and skills: `connectors_used_count`, `distinct_connectors_used_count`, `distinct_skills_used_count`
- Projects: `distinct_projects_created_count`, `distinct_projects_used_count`
- Files and artifacts: `distinct_files_uploaded_count`, `distinct_artifacts_created_count`, `distinct_shared_artifacts_viewed_count`

**The Cowork shape** comes from `cowork_metrics`, which has seventeen counters:

- Volume: `action_count`, `message_count`, `dispatch_turn_count`, `distinct_session_count`, `artifacts_created_count`
- Connectors, plugins and skills: `connectors_used_count`, `distinct_connectors_used_count`, `plugins_used_count`, `distinct_plugins_used_count`, `skills_used_count`, `distinct_skills_used_count`
- File editing: `file_edit_count`, `sessions_with_file_edits_count`, `edit_tool_count`, `multi_edit_tool_count`, `notebook_edit_tool_count`, `write_tool_count`

**The unified object reuses both shapes.** `chat_cowork_unified_metrics` records activity while a member had Chat and Cowork unified turned on, meaning Cowork's features inside claude.ai chat. Its `chat` child has the same fields as `chat_metrics`, and its `sessions` child has the same fields as `cowork_metrics`.

**Decision.** Define one chat table and one Cowork table, and add a column that records which object a row came from. `chat_metrics` and `chat_cowork_unified_metrics.chat` load into the first table, while `cowork_metrics` and `chat_cowork_unified_metrics.sessions` load into the second. The loader must tolerate a missing or null unified object, because the response omits it where Chat and Cowork unified is not available.